**`usage` and `usage.iterations` with auto-resume**

`usage` reports the total for the whole turn when the Anthropic Python SDK's `BetaAutoResumeMiddleware` has finished that turn across several requests. This middleware is the one that sends follow-up requests after a response stops at `max_tokens`, the server timeout or `pause_turn`.

There is one exception. If more than one model served the turn, `usage` covers only the last model. `usage.iterations` is the field that covers all of the models in that case.